If Claude Code still flags risky calls after file edits but never produces an end-of-turn or commit security review, one possible cause is that the working directory is not a git repository. The security-guidance plugin builds those two reviews from a diff against git state, so where there is no repository they are skipped and nothing is reported. Only the plugin's per-edit pattern check keeps working in a directory that git does not track.